# Reading the platform scope of a Claude announcement

A Claude change rarely applies everywhere in the same way. Five announcements from late 2026 show the different shapes that scope can take.

**A date tied to one platform.** Claude Sonnet 4.5 (`claude-sonnet-4-5-20250929`, `claude-sonnet-4-5`) was retired on the Claude API on November 30, 2026, and all requests to it there started returning errors. Claude Sonnet 5.5 was the recommended upgrade. Likewise, the January 22, 2027 retirement scheduled on November 23, 2026 for Claude Opus 4.5 (`claude-opus-4-5-20251101`, `claude-opus-4-5`) was a Claude API date. For either model, Model deprecations lists what applies on other platforms.

**A named list of platforms.** Enterprise Frontier Safeguards (EFS), which is Zero Data Retention (ZDR) for eligible organizations using Claude's most capable models, launched in beta on November 23, 2026 in three places: Claude Platform, Claude Platform on AWS, and Claude Models on Google Cloud (Anthropic managed). Workspaces on Anthropic-managed storage were outside it.

**A different operator.** Claude Managed Agents reached Amazon Bedrock in beta on December 1, 2026. There, AWS ran the service, usage was billed by AWS, and AWS IAM controlled access.

**Partial coverage.** The beta Terraform provider for Claude Platform, released December 3, 2026, managed many of its resources on Claude Platform on AWS and on Claude Models on Google Cloud (Anthropic managed). On Claude Managed Agents on Amazon Bedrock, it managed agents, memory stores, and memories.

Two of these offerings involve AWS, and they are listed separately. The EFS launch named Claude Platform on AWS, while the three-resource Terraform list belongs to Claude Managed Agents on Amazon Bedrock.